**`headersHelper` text and output requirements**

`headersHelper`, the command that supplies headers for Claude Code plugin archive downloads (v2.1.238 or later), follows the same rules on a marketplace `url` source and on a plugin entry. Its text is at most 500 characters of printable ASCII, with no run of four or more spaces. It must print one JSON object of header names and string values on stdout, then exit 0 within 10 seconds.

```json
{"Authorization": "Bearer eyJhbGciOiJSUzI1NiJ9"}
```

If the command fails, the fetch or download it was run for doesn't happen.